The new CA's fingerprint can belong on the expected list even after you abandon that certificate authority (CA). This applies when checking an MCP tunnel in Claude Enterprise where you went back to the old CA. If a proxy might still serve a certificate from the new CA, add the new fingerprint to the list that the Owner compares with **Certificates**. Include proxies on added hosts when you judge this.